Claude may decline to overwrite the content of a file even though that file's Microsoft Purview label is not on the organization's blocked list. Any label that Microsoft reports is enough to stop a content replacement. Reading or changing an item is likewise refused when the email or file carries a blocked label, or when its label can't be determined. These refusals come from sensitivity label blocking, which Owners and Primary Owners on Claude Enterprise plans set up for the Microsoft 365 connector.